Defining a connection and referencing it by name are separate steps when Claude uses tools hosted on a remote MCP server through the Messages API's beta MCP connector. Both belong in the same request, and skipping the second produces a validation error. The definition goes in `mcp_servers`. The reference goes in `tools` as an `mcp_toolset` entry, exactly one per listed server, with `mcp_server_name` repeating that server's `name`:

```json
{
  "mcp_servers": [{"type": "url", "url": "<server URL>", "name": "inventory"}],
  "tools": [{"type": "mcp_toolset", "mcp_server_name": "inventory"}]
}
```